One commit, made in one message, with no accompanying text: that is the result requested of Claude by the commit command in Anthropic's claude-agent-sdk-python repository. Staging and committing are to happen together, since several tools can be called within a single response. The closing instructions read: "Do not use any other tools or do anything else. Do not send any other text or messages besides these tool calls." The commit is to be based on the changes that the command shows. These directions come from the Claude Code slash command file `.claude/commands/commit.md`.